A team that skips Workload Identity Federation when deploying Claude Platform MCP tunnels (research preview) with Helm takes on the credential work itself. First create the tunnel in the Claude Console and collect its ID, token and domain. Next, use `openssl`, version 1.1.1 or newer, to produce a CA plus a server certificate, and register that CA through the Console. The credentials reach Kubernetes as Secrets you supply. This path is called manual provisioning.